A finished data pack workbook is named with the company and the date, following the pattern `CompanyName_DataPack_YYYY-MM-DD.xlsx`. Inside it, a reviewer should find a rationale for every normalization adjustment, assumptions that are plainly stated and reasonable, and citations given as document page numbers, URLs or data source references. The naming rule and these documentation checks belong to the datapack-builder skill, which Anthropic publishes in the investment-banking plugin of its financial-services GitHub repository.